**Q: Big PDF, only need a few pages. Can Claude Code read a range?**

Yes. Claude Code 2.1.30 added a `pages` parameter to the Read tool for PDFs, so a specific page range can be read. The changelog gives this example:

```
pages: "1-5"
```

That release also changed what happens when you reference a large PDF with an `@` mention. A PDF of more than 10 pages now returns a lightweight reference instead of being inlined into context. The threshold is strictly above 10 pages, and it applies to PDFs that are `@` mentioned.